A wedding-planning assistant rebuilds its instructions on every turn. It writes the current guest count into the system prompt, hides the venue-search tool once a venue is booked, and shortens old messages. It also returns the model's thinking blocks, the parts of a response that hold its reasoning, with each new Messages API request.

That combination needs to change for Claude Haiku 5.5. When an application sends thinking blocks back, the conversation should stay append-only: `system`, `tools` and earlier `messages` remain as they were between requests, and new turns are only added at the end.

The developer fixes the system prompt and tool list for the life of each conversation, stops editing past turns, and reports a changed guest count in the newest user message. The rule covers code arriving from Claude Haiku 4.5 or any earlier Haiku model.